`ralph-wiggum`, a Claude Code plugin from the deprecated `claude-code-plugins` marketplace, has a new name: `ralph-loop`. The plugin's commands now begin with the prefix `/ralph-loop:`. If you had `ralph-wiggum` and those commands aren't available to you, install the renamed plugin from Anthropic's official marketplace in your shell:

```bash
claude plugin install ralph-loop@claude-plugins-official
```